Argo CD keeps a hotel chain's cluster matched to its configuration source, including the self-hosted Claude Managed Agents deployment behind the concierge chat. An engineer is about to scale components to zero for a database restore and wonders whether the tool will interfere, and when it can safely resume.

It can interfere. A tool that manages the deployment on Kubernetes can undo the engineer's changes and restart what was stopped, so its automated sync must be turned off before the dispatcher, sandbox pods, and servers are stopped for the database swap. A restart matters because everything has to be down at the swap, or sessions created since the backup can lose their files before they are copied.

Sync stays off until two conditions hold: everything is running again, and the tool's source matches what the engineer deployed. The same rule covers any similar management tool.